**Choosing how to pair a skill with a subagent in Claude Code**

When the task is written in `SKILL.md` and an agent type should execute it, supplying the system prompt and loading CLAUDE.md according to its startup context, use a skill with `context: fork`. The inverse case is a custom subagent whose markdown body is the system prompt and whose task is the delegation message from Claude. It starts with preloaded skills, plus CLAUDE.md as its startup context determines. That arrangement is a subagent with a `skills` field.